**`BetaComputerMemberInput` and its companion type**

`BetaComputerMemberInput` is the TypeScript type of the `input` parameter when you override `execute` on `BetaAbstractComputerToolset20260801`, the beta computer toolset class in the Claude TypeScript SDK. Its companion, `BetaComputerMemberName`, is the type of `name`. One import brings in both:

```typescript
import type {
  BetaComputerMemberInput,
  BetaComputerMemberName
} from "@anthropic-ai/sdk/resources/beta";
```

An `execute` override also counts as implementing `type`, `key`, and `hold_key`, so the constructor needs `confirm` or those tools turned off with `configs`.